**SQL to freeze every scheduled deployment on Kubernetes?**

*Self-hosted Claude Managed Agents, databases already swapped, servers still off. One statement, please.*

Connect to `<database>` as `<role>`, the database and role named in your server's connection string, and run:

```sql
UPDATE deployments SET paused = TRUE, next_run_at = NULL
  WHERE archived_at IS NULL AND NOT paused RETURNING id;
```

The `WHERE` clause selects each scheduled deployment that is neither archived nor already paused in the restored data. `RETURNING id` prints the IDs of the deployments that you just paused, and you should save that output. Without this statement, scheduled deployments run on the schedules in the backup, even ones that were archived, paused, or edited later. The step is for backups taken on 0.20.0 or later; skip it for a backup from an earlier release.